# Audit notes: four `budget_tokens` entries found in an inherited codebase

A search of the repository turned up four Claude Messages API configurations that send `thinking: {"type": "enabled", "budget_tokens": N}`. This is manual extended thinking, the legacy mechanism. Each entry was checked against its model.

**Entry 1: `claude-opus-4-7`, budget 4000, `max_tokens` 12000.** Broken. Claude 4.7 and later models reject manual extended thinking with a 400 error. Claude Opus 4.7 and Claude Opus 4.8 take adaptive thinking only, in which Claude determines when and how much to think. Replace the budget with `thinking: {"type": "adaptive"}` and set depth through `output_config: {"effort": "medium"}`.

**Entry 2: `claude-sonnet-4-6`, budget 12000, `max_tokens` 12000.** The mode is valid, but the number isn't. The budget must be less than `max_tokens` so that the response has room, and the only exception is interleaved thinking, which this call doesn't use. Claude Sonnet 4.6 supports adaptive thinking as well, as does Claude Opus 4.6, so switching modes is also possible.

**Entry 3: `claude-opus-4-5-20251101`, budget 5000, `max_tokens` 12000.** Valid, and manual is the only mode that Claude Opus 4.5 supports. The model is deprecated on Anthropic-operated platforms.

**Entry 4: Claude Sonnet 4.5, budget 3000, `max_tokens` 8000.** Also manual only. This model is retired except on Amazon Bedrock (`bedrock-runtime`), so confirm where the call runs.

Two findings apply to every entry. All four models have thinking off by default, so removing `thinking` stops it altogether. Also, a code comment calls the budget a "hard limit", which is wrong. It is a target and not a strict cap, and it applies to the full thinking, not to the summary in the response.